**Two different 400s mention the wait tool. Aren't they the same problem worded twice?**

They check separate conditions. Once `messages` include a running result (`status: "running"`) or a late result (one following an earlier result of the same call), the Claude Messages API requires both of these:

- An entry for the wait tool in `tools`. Without it you get `a request with a running or late result needs an entry for the wait tool`.
- The tool still available after the last message. If a mid-conversation tool change took it away, you get `must leave the wait tool available after its last message`.

Finishing every call doesn't lift the second requirement. It lasts as long as such results remain in `messages`.